**Q: Quick check on the timestamps in the Zoom plugin's Meeting SDK signature code: `tokenExp` just gets the same value as `exp`, right? And how long does the signature last?**

That's right. In the Pattern 3 signature example from the Zoom plugin in anthropics/knowledge-work-plugins, the JWT payload sets `tokenExp` equal to `exp`. The example computes `iat` as the current Unix time in seconds minus 30, so it is backdated by half a minute. It then sets `exp` to `iat` plus 2 hours, written as `60 * 60 * 2` seconds.

```javascript
const iat = Math.floor(Date.now() / 1000) - 30;
const exp = iat + 60 * 60 * 2; // 2 hours
```

The two hours are counted from the backdated `iat`, and the payload carries `tokenExp: exp`.